**Q: My example for a Zoom skill needs a token. It's only sample code, so pasting the value inline is fine, isn't it?**

No. The maintenance checklist in the contribution guide of the Zoom plugin in anthropics/knowledge-work-plugins, which is used before merging documentation or skill changes, covers this case. If an example includes credentials, it should reference `.env` keys rather than hardcoded values. A neighboring item deals with other details tied to your own computer: "Never commit machine-local absolute paths or machine-specific endpoints." The guide's illustration of a machine-local absolute path is `/home/your-user/...`. Before merging, replace the pasted token with a `.env` key reference and remove any such paths or endpoints.